**Memory store `metadata`**

`metadata` is an optional map of string key-value pairs on a Claude API memory store, the container for agent memories created with the beta endpoint `POST /v1/memory_stores`. The pairs are for the developer's own use; a typical one records the end user that the store belongs to. The agent does not see these pairs. There is also a limit on querying: lists cannot be filtered by metadata.